Oskar, a freelance data analyst, saved the identifier of a file stored through the Claude API and came back to it after a long holiday. His request now returns HTTP status 404. He checks the identifier twice and finds no typo.

The answer is in the error code. The response contains:

```
error_code: "file_expired"
```

The Claude Files API returns this code with status 404 when the file's `expires_at` has passed. Past that point, the file's content is no longer available. Oskar's identifier was typed correctly, and the expiry time is what ended his access to the content. He adds a check to his script for `file_expired`, so that this case gets its own log message naming `expires_at` as the cause.